The phrase "outbound-only" refers to how an MCP tunnel on Claude Platform (research preview) is connected, not to where its requests go. The cloudflared connector dials out from your network to the tunnel edge, Cloudflare's servers, so your firewall sees only egress on port 7844 and no inbound port is opened. Once that connection is established, MCP requests move the opposite way over it, from Anthropic toward your network.